**How to catch linked billing errors in the Anthropic SDKs**

Linked billing (Claude Platform OAuth, beta) charges Claude API requests to a customer's linked organization. Handling its refusals in an Anthropic SDK takes two steps: catch the error class for the HTTP status, then read the error code that names the specific refusal.

**Step 1: catch by status.**

| Language | `402` | `403` |
| --- | --- | --- |
| General name | `PaymentRequiredError` | `PermissionDeniedError` |
| Ruby | `Anthropic::Errors::PaymentRequiredError` | `Anthropic::Errors::PermissionDeniedError` |
| Java, PHP | `PaymentRequiredException` | `PermissionDeniedException` |
| C# | `AnthropicPaymentRequiredException` | `AnthropicForbiddenException` |
| Go | `*anthropic.Error` | `*anthropic.Error` |

Outside Go, a class covers all errors with its status, so catching it doesn't identify the cause. Go uses `*anthropic.Error` for every status, and you check its `StatusCode` to find out which one you have.

**Step 2: read the code.** The accessor is `error_code`, spelled `errorCode` in TypeScript, `ErrorCode` in C#, `ErrorCode()` in Go, `errorCode()` in Java and `getErrorCode()` in PHP. In a raw `/v1/messages` response, the code is found at `error.details.error_code`, with a value such as `linked_organization_spend_limit_reached`.

**Step 3: cover errors without a code.** The linked billing `401` and `503` errors have none. On `/v1/messages`, branch on the status and `error.type` for those.

**Step 4: group two `403` codes.** Route `user_profile_billing_not_authorized` and `user_profile_not_billable` to one handler. The first means that no connection lets the request bill the user profile it names, and the response gives no reason. A request matching causes of both, such as a wrong credential for an unlinked customer, can receive either code. If one code's causes don't explain the refusal, check the other's.